Seeing the reason `it isn't open to your account yet` at startup can mean that the installed Claude Code is older than v2.1.323. Versions before that one start without Code Mode, sometimes with that reason and sometimes without it. v2.1.323 is the minimum on both release channels for Code Mode, the experimental feature where Claude writes JavaScript that makes several tool calls in one step, and certain setups, including cloud providers and agent teams, require newer versions.